Before a release, Dana wants to turn on a check about tests and turn off two warnings she no longer needs. She would rather change all three in one pass than repeat the process for each.

The hookify plugin's configure command allows that. It has Claude ask through the AskUserQuestion tool, which presents the user with options to pick from, and it sets `"multiSelect": true` so that several rules can be chosen at once:

```json
{
  "questions": [
    {
      "question": "Which rules would you like to enable or disable?",
      "header": "Configure",
      "multiSelect": true,
      "options": [
        {
          "label": "warn-console-log (currently disabled)",
          "description": "Warns about console.log in code"
        }
      ]
    }
  ]
}
```

Every existing hookify rule appears as an option. Dana selects all three, and each selected rule is toggled to its opposite state.